Restricting a lead agent to a handful of sites also restricts the helpers it spawns. A helper cannot act as a way around the restriction, even when its own configuration names additional domains, because its searches and fetches must also pass the lists of each agent that called it and the lists the coordinator holds at that moment. Claude Managed Agents multiagent sessions (beta) enforce this by layering `allowed_domains` and `blocked_domains` on the `web_search` and `web_fetch` tools, so that access never widens through delegation.